The build-mcpb skill in the mcp-server-dev plugin (anthropics/claude-plugins-official on GitHub) builds a Python MCPB bundle, meaning a local MCP server packaged with its runtime, in two commands. The first uses pip's `-t` option to vendor the dependencies from `requirements.txt` into the subdirectory `server/vendor`, and the second packs the bundle. The server's entry script then has to prepend that subdirectory to `sys.path`.

```bash
pip install -t server/vendor -r requirements.txt
npx @anthropic-ai/mcpb pack
```